A ski resort's snow-report generator calls the Claude API from a small server in the lift office. Its maintainer tries that client against a host that uses P-384 keys, and the secure connection dies during the TLS handshake with `wrong curve`.

This matters because the certificates for `api.anthropic.com`, `platform.claude.com`, and `claude.ai` are changing to P-384 keys. Two fixes are available:

* **Enable TLS 1.3.** This is the recommended choice, and the Claude API will require TLS 1.3 in the future.
* **Enable the P-384 curve**, whose name is `secp384r1`.

Either fix is an addition to the configuration. The maintainer leaves every TLS version and curve that is already enabled switched on, since turning them off can break connections. With the future requirement in mind, TLS 1.3 is the setting to try first.